**Q: My MCP server isn't in Anthropic's directory. How do I build a URL that fills in the Add custom connector form on claude.ai?**

Use a custom connector install link:

```text
https://claude.ai/customize/connectors?modal=add-custom-connector&connectorName=NAME&connectorUrl=ENCODED_URL
```

It takes three query parameters. Set `modal` to exactly `add-custom-connector`. Put the display name that users will see in `connectorName`. Give `connectorUrl` your MCP server URL in percent-encoded form. A server at `https://mcp.example.com/` named Example produces:

```text
https://claude.ai/customize/connectors?modal=add-custom-connector&connectorName=Example&connectorUrl=https%3A%2F%2Fmcp.example.com%2F
```

The link only prefills the dialog, so the user still reviews the values and confirms before the connector is added.